**Finding the instruction an unattended agent starts with**

Dev's team runs an agent that produces a file each morning with nobody typing a prompt. A new colleague asks where the agent gets told what to do, and Dev can't find the wording anywhere in their repository.

In the Claude API's Managed Agents beta, initial events are among the things a deployment binds to an agent so it can run autonomously, along with an environment, credentials and an optional schedule. Dev calls `GET /v1/deployments/{deployment_id}` and reads the `initial_events` array. In Anthropic's example response it holds one user message event:

```json
{
  "type": "user.message",
  "content": [
    {
      "type": "text",
      "text": "Compile yesterday's orders into report.md."
    }
  ]
}
```

The event's `type` is `user.message`, and its `content` is an array rather than a plain string. The wording sits in the `text` field of a block with `"type": "text"`.